**I assumed Accept edits only covers file changes, but my cloud session ran shell commands without checking with me. Is that normal?**

Yes. In most Claude Code cloud sessions, Accept edits mode lets Claude run most shell commands and make most file edits without asking. That is broader than on your own computer, where `acceptEdits` auto-approves file edits and common filesystem commands such as `mkdir`, `mv`, and `cp` inside your working directory, and other Bash commands outside the built-in read-only set still prompt.

Cloud sessions also honor `defaultMode: "acceptEdits"` from settings:

```json
{
  "permissions": {
    "defaultMode": "acceptEdits"
  }
}
```

The other modes offered in cloud sessions are Plan and, unless your organization turns it off, Auto.